After a two-day online seminar on Zoom Events, a training manager wants to see what the hosts did regarding participants, both for the whole event and for each session. She also wants her staff to be able to change those entries from an internal page.

The relevant permissions are the attendee actions scopes, found in the classic OAuth scopes reference of the partner-built Zoom plugin (anthropics/knowledge-work-plugins). They concern attendee actions performed by the host for an event or session.

To view them, an app requests `zoom_events_attendee_actions:read` or `zoom_events_attendee_actions:read:admin`, which list the APIs List event attendee actions and List session attendee actions.

To change them, it requests `zoom_events_attendee_actions:write` or `zoom_events_attendee_actions:write:admin`, which list Update event attendee actions and Update session attendee actions. Her report maps to the read pair and the editing page to the write pair.